Errors can appear when an application moves to a newer Claude model and nothing but the model ID has been edited. The remedy is the migration guide for the new model. A second source of surprise is effort, the setting that controls thinking, tool calling, and self-verification: the newer model may default to another level, and it may think more or less at a level of the same name. For that reason, an upgrade on the Claude Platform includes running an effort sweep again on the new model.